A platform architect is drawing up an inventory of what his team would need to replace if it stopped using an unmaintained integration. The integration is the Dynatrace MCP Server, a Claude marketplace plugin for Dynatrace observability data, and he has reached the tools with "davis" in their names.

There are three of them. `chat_with_davis_copilot` is named for conversing with Davis Copilot. The remaining pair concerns Davis analyzers: `list_davis_analyzers` for listing them and `execute_davis_analyzer` for running one.

The inventory matters because the package is deprecated and no longer maintained. Its listing points local development users, in editors such as Cursor or IntelliJ, to Dynatrace-for-AI + dtctl. Agent-to-agent use cases, such as GitHub Coding Agent, are pointed to the Dynatrace Remote MCP Server.